`CHAIN-BREAK` in the output of `prefix_diff.py`, a Python script that compares consecutive captured Claude API requests, reports damage to the sequence of replayed `thinking` blocks. The script prints it on its `!` chain line when turns that were already sent come back with their thinking blocks changed in a way the API rejects on models with preserved thinking, such as Claude Sonnet 5.5. A block removed mid-sequence and a reorder are the typical causes. The line marks an actual break, not a warning, and it is counted in the script's exit status.